`user-profiles-billing-2026-10-01` is the beta header in a three-part guard for Linked billing (Claude Platform OAuth, beta). Its companions are the `anthropic-user-profile-id` header, which names the customer, and `billing_policy` with `bill_to: "user_profile"`. Send all three on every Claude API request from a process where `ANTHROPIC_API_KEY` might be set beside a customer's OAuth access token. If the key goes out on a guarded request, two results are possible: the request fails, or it bills the customer named in the header.